Imagine Claude asking, in one batch of parallel calls, for both a web search and a lookup in the developer's database. The search is a server tool that Anthropic runs, and the lookup is a client tool that the application runs. Here the Claude API returns control to the application first and holds the search until the client tool results come back. The response shows this state through `stop_reason: "tool_use"` plus a `server_tool_use` block for which no result block exists so far.